Devon, a freelance translator, uses AI most days but works by feel. Some sessions save him an hour while others waste one, and he is unsure whether his habits are responsible ones. He would like a structured method for working with AI, one that treats speed and ethics together.

The course that matches is "AI Fluency: Framework and foundations" at Claude Academy (academy.claude.com), Anthropic's free education site. It teaches how to collaborate with AI effectively, efficiently, ethically, and safely. Its organizing tool is the 4D framework, named for its four parts: Delegation, Description, Discernment, and Diligence. Devon can find the course among the AI Fluency offerings on the site and use the framework as the structure his daily practice has lacked.